**Q: I'm about to submit a Skill folder to one of Anthropic's directories. The only terms I remember are the MCP Directory Terms and Conditions, and those were just for MCP servers, right? So nothing applies to me?**

The Anthropic MCP Directory Terms and Conditions were the prior version. The terms that govern submissions now are the Anthropic Software Directory Terms, and a Skill folder falls squarely under them. They apply when you submit an MCP server, Skill folder, plugin, app, or other software, container, or data, which they collectively call "Software". The destination is broad too: any Anthropic directory, repository, surface, or similar offering counts, and these are grouped under the name "Directories". Submitting your Skill folder for inclusion is what brings the terms into play.